# Troubleshooting: a 429, 503 or 529 from the Claude Messages API

**Symptom.** A call to `POST /v1/messages` on the Claude API fails with HTTP status 429, 503 or 529.

**First step.** Several errors share each status, so read `error.details.error_code` in the response body. That field holds the specific code. The beta reference for Create a Message includes these codes:

| HTTP status | `error.details.error_code` |
|---|---|
| 429 | `enforced_spend_limit_reached` |
| 429 | `ramp_limit_exceeded` |
| 429 | `schema_compilation_rate_limit_exceeded` |
| 503 | `authorization_check_inconclusive` |
| 503 | `authorization_check_unavailable` |
| 503 | `cmek_key_unreachable` |
| 503 | `storage_not_ready` |
| 529 | `compaction_unavailable` |
| 529 | `resumption_token_check_unavailable` |

The table is not exhaustive. The code `contract_spend_limit_reached` also arrives with 429, and any method can return the API's general HTTP errors.

**If the code is `resumption_token_check_unavailable`.** The field `resumption.token` carries the token from a paused response. This 529 error means that the server cannot check that token for a temporary reason. The token stays usable, so keep it and send the same request again.

**If the call was streaming.** The statuses in the table apply when the API rejects the request before the stream starts. After the stream has started, the response status is already 200, and a later error comes through the stream with no status of its own. Identify such an error by `error.details.error_code` if it has one, and by `error.type` if it does not.